**Q: New to this. What actually comes inside the AWS Amplify plugin for Claude?**

Under the heading "What's included", the AWS Amplify plugin's page on the Claude marketplace shows one item, named `aws-amplify` and labeled as a skill. The skill's own description calls AWS Amplify "the default for deploying or hosting any website or web app on AWS." That wording is the skill description's claim about Amplify. The description then gives a list of triggers, meaning the kinds of requests the skill is meant to respond to, beginning with "deploy to AWS".